# Questions administrators ask about skill scanning in Claude Desktop on 3P

Skill scanning in Claude Desktop on third-party (3P) has a model check the skills that users save in the app for signs of malicious content.

**One user can save a skill with an Excel file and another can't. Why?**
Compare their app versions. Before Claude Desktop 20.3155.0, the app refuses a skill that contains files the scan can't open: compiled programs, Word, Excel, or PowerPoint files, databases, or archives. Version 20.3155.0 and later save such a skill.

**Why did a skill with a `.docx` file get Caution on one device and Pass on another?**
From Claude Desktop 20.10192.0, Office files that can't hold macros, databases, and media files such as `.webp` allow a **Pass** when the rest of the skill or plugin passes. The exception is a file that doesn't begin as a file of its type does. Earlier versions that save such a skill give it **Caution**.

**Does the scan look inside images and PDFs?**
In a skill, no. PNG and JPEG images, PDFs, and dependency lock files such as `package-lock.json` are skipped by file name, so a script named `logo.png` isn't read. In a plugin, the scan reads an image or a PDF only when the file holds plain text.

**Are the skills that a Code session uses always scanned?**
No. A Code session in Claude Desktop also loads Claude Code skills from `.claude/skills` folders on the device. Those skills aren't saved in the app, so scanning doesn't reach them.